**Forum answer: "My Claude API agent is slow, bulky, and overruns its code cells"**

> My trip-planning agent uses web search, web fetch, code execution, and the advisor tool. Responses are huge, advisor turns drag, and long route calculations hit a time limit. Do I need beta access to fix this?

You have three separate problems, and June 2026 releases addressed each one.

**Overrunning cells.** The code execution tool has a 90-second execution time limit per cell. Version `code_execution_20260521`, supported from June 11, 2026, disclosed that limit in the tool description so Claude could budget long-running cells. The change was disclosure of the limit. Select the version through the tool's `type`, as in this fragment:

```json
{"type": "code_execution_20260521"}
```

**Huge responses.** That same day brought `web_search_20260318` and `web_fetch_20260318`. Both added `response_inclusion`, a parameter for agentic workflows that drops consumed result blocks from the API response. Move both web tools to these versions to get it.

**Slow advisor turns.** From June 2, 2026, the advisor tool accepted `max_tokens`. It goes on the advisor tool definition, at the path `tools[].max_tokens`, and caps what the advisor model outputs on each call. It was meant for workloads that don't need full-length advisor responses, where it reduced latency and output token cost. If your advisor only has to pick between two itineraries, that describes you. If you rely on its long explanations, think before capping.

On your last question: the three June 11 tool versions required no beta header.